Estimating what a workload on Claude Platform will cost can take more than a model's base input and output prices. Batch API requests are discounted, and prompt caching has its own rates, with the cache read price differing by model. The full list, including both the batch discounts and the caching rates, is at https://platform.claude.com/docs/en/about-claude/pricing, the Claude Platform Pricing page.